**Strong typing against ease of learning in Zoom's APIs**

A team choosing how to call Zoom faces two differences beyond the number of endpoints. One option is easier to learn and leaves the schema optional (OpenAPI): that is the Zoom REST API. The other is harder to learn and always comes with a schema that is required and strongly typed: the beta Zoom GraphQL API. The partner-built Zoom plugin in Anthropic's knowledge-work-plugins GitHub repository sets out this contrast in the GraphQL reference of its rest-api skill.